The `transcripts` and `review` roles have write conditions that can name the encryption key of an Amazon S3 customer-owned storage bucket. When you move such a bucket to a new key under Enterprise Frontier Safeguards (beta), and you created the IAM roles with your own tooling, those write conditions must allow the new key wherever they name it. The wider rule is that every role must be allowed to use the new key, with `media-erasure` as the single exception.